Ingrid, a machine learning consultant, has one sprawling notebook that demonstrates three techniques, sends long prompts and works only when the cells are run out of order. She wants to reshape it into something Anthropic's Claude example collection would accept.

The notebook best practices in the CONTRIBUTING.md of the Claude Cookbooks (anthropics/claude-cookbooks) address each problem. To keep notebooks focused, the guide asks for one concept per notebook, clear explanations and comments, and expected outputs included as markdown cells, which are a notebook's formatted text cells. Under testing, it asks that notebooks run from top to bottom without errors, use minimal tokens for example API calls and include error handling.

For Ingrid, this points to splitting the file into three notebooks, reordering the cells so that each one runs cleanly, shortening the example calls and adding error handling.